**Q: Claude Code says the server is limiting my requests. Have I used up my plan? Should I buy more usage?**

If the message is the one below, your plan quota is not the cause:

```text
API Error: Server is temporarily limiting requests (not your usage limit)
```

The API applied a short-lived throttle that is unrelated to your plan quota. Claude Code distinguishes the two cases by the response headers: a real limit response carries unified quota headers, and this throttle arrives without them.

Wait briefly and try again. If the error persists, check [status.claude.com](https://status.claude.com). A plan allowance that has run out produces different wording, such as `You've hit your session limit · resets 3:45pm`.